A head of learning and development at a hotel group is comparing training options. Her checklist asks who gets in, who designs the course, how large the classes are, and what participants come away with.

For Claude Frontier Academy, Anthropic's program of deep, hands-on training with Claude, each item has a stated answer. Admission is nomination only, with a high bar for every program. The programs are designed by Anthropic practitioners and grounded in real work. Participants learn in small cohorts with peers from other leading organizations. The training leads to an Anthropic credential that, in Anthropic's words, "proves capability." Since there is no way in except nomination, her part would be to help the company identify its strongest people and put them forward. The Academy starts with Anthropic's enterprise customers and partners.